**My worry with any DCF is that it spits out a share price nobody has tested. Does the command in anthropics/financial-services check its own result?**

It does. The discounted cash flow (DCF) command in the financial-analysis plugin has a cross-check step that follows the completed model, and it tells Claude to validate four things. First, Claude compares the EV/EBITDA multiple (enterprise value over EBITDA) implied by the DCF with the peer median. Second, it compares the implied P/E (price to earnings) with the peer median. Third, it looks at terminal value as a percentage of enterprise value. Fourth, it sets the growth embedded in the valuation against peer growth rates. The peer figures come from the comparable company analysis run earlier in the workflow.